**Why a Free claude.ai account can't publish a plugin**

A developer signed in to claude.ai on a Free account has no way to submit a plugin bundle or an MCP connector to Anthropic's directory at claude.ai/directory. The directory takes submissions only from paid accounts. Before starting, the developer should confirm that the claude.ai account being used is on the Pro, Max, Ultra, Team, or Enterprise plan.